**Skipping the wait tool to get around a HIPAA readiness restriction**

*If an organization has HIPAA readiness enabled, is only the `wait` tool blocked? Could a request still answer a slow call with `status: "running"`?*

No. Async tools on the Messages API are unavailable as a whole to an organization with HIPAA readiness enabled. The API returns a 400 error when a request contains any one of these:

- the wait tool (`wait_20261101`) in `tools`
- a running result, meaning a `tool_result` block with `status: "running"`
- a late result, meaning a later `tool_result` block for a call that already got its first answer

Removing the wait tool leaves the running result in the request, so it still fails. Choosing a supported model, Claude Opus 4.8 or newer, doesn't lift the restriction either.